**Q: I've barely written a prompt, yet my computer use requests start at thousands of input tokens. Where do they come from, and can I trim them?**

They come from the toolset definition. Computer use on the Claude API follows standard tool use pricing, and declaring `computer_toolset_20260801` with its default members (the individual tools in the toolset) adds about 4,500 input tokens to a request. More precisely, it is about 4,590 on Claude Sonnet 5 and about 4,520 on the other supported models. That total includes both the member tool definitions and the tool use system prompt, which the API adds automatically when tools are present. To cut it, disable the `zoom` member through `configs`, which takes off about 410 tokens.